No notice from Anthropic reaches an app when a user's lasting link to it ends. Developers using Sign in with Claude (beta) therefore can't wait for an alert, and should handle the case in their token refresh logic. After the link, known as a sign-in connection, is gone, the app's next refresh attempt fails, and the error it receives is `invalid_grant`.